**`apfs.util` with `-t`, then a listing**

`apfs.util`, given the `-t` option, turns the `mnt` line in `/etc/synthetic.conf` into the `/mnt` link with no restart. It completes macOS preparation for Claude Managed Agents memory stores on a self-hosted worker (beta):

```bash
sudo /System/Library/Filesystems/apfs.fs/Contents/Resources/apfs.util -t
ls -ld /mnt /mnt/memory
```

Start the worker when the listing's first line ends with `/mnt -> System/Volumes/Data/mnt` and its second shows that the worker's user owns `/mnt/memory`.